**A colleague just made a tool call through our Claude Enterprise MCP tunnel. Where's the response code, and what do the values mean?**

It's in the `mcp-proxy` log; read it within 2 minutes of the call. Helm:

```bash
kubectl -n mcp-tunnel logs -l app.kubernetes.io/component=gateway \
  -c mcp-proxy --prefix --tail=-1 --since=2m | grep "request completed"
```

Docker Compose, from the deployment directory:

```bash
docker compose logs --since 2m mcp-proxy | grep "request completed"
```

Pick the line whose `request_host` is the connector's hostname. Its `status` field is your MCP server's response. A `200` or `202` at the time of the request shows that the tunnel works. A `401` before sign-in is normal. With any other status for the call, or no line at all, you need to find where the request failed.